**I maintain Claude agents in C# and Go. My plan is to put approval logic in the code that iterates the tool runner, in both. Will that hold?**

It won't block anything by pushing messages in either language. With the C# tool runner (beta), `runner.PushMessages(...)` doesn't stop the tool function, so the action happens even after you supply a refusal. With the Go runner, `AppendMessages` doesn't take over the turn at all.

Move the gate into the tool. In C#, check for approval in `Run` and return a "user declined" result instead of executing. In Go, make the same check in the tool's handler. If you are free to restructure, note that Anthropic recommends a manual agentic loop for human-in-the-loop approval, where your code decides whether each tool runs.